Find and replace in Claude Sheets, the spreadsheet built into Claude (beta on Pro, Max, Ultra, Team, and Enterprise plans), opens with Ctrl+H, or Cmd+Shift+H on Mac. It works on text in the current tab or in the selected cells. Formula results, dropdowns, and checkboxes can't be changed with it. For the full list of keyboard shortcuts, select a cell and press Ctrl+/, or Cmd+/ on Mac.